**Q: My guess is that memory handling was the big mismatch when Bun moved from Zig to Rust. Correct?**

Yes. Anthropic's July 16, 2026 migration article names manual memory management as the gap, and notes that C and C++ work the same way as Zig.

```zig
fn readConfig(allocator: std.mem.Allocator) ![]u8 {
    const buf = try allocator.alloc(u8, 1024);
    // ...fill buf...
    return buf; // caller must free this — but only the comment says so
}
```

A Zig caller that forgets `defer allocator.free(buf)` still compiles, and the leak surfaces only at runtime.

```rust
fn read_config() -> Vec<u8> {
let buf = vec![0u8; 1024];
// ...fill buf...
buf // ownership moves to the caller; memory is freed automatically
}
```

In Rust, ownership moves to the caller and drop is automatic, so there is no free call to forget. Using the value after it has moved, or freeing it twice, does not compile.